For a speaker to sound the same through an ad made of several clips, every later clip needs the first clip's audio as a reference. The opening segment is therefore rendered first, with native audio, and its soundtrack is saved as an MP3:

```bash
ffmpeg -y -i seg1.mp4 -vn -acodec libmp3lame -q:a 2 seg1-audio.mp3
```

After the user confirms that this segment looks right, the remaining segments (2 to N) are generated in parallel, and each `quickdesign video generate` call carries `--reference-audio seg1-audio.mp3`. The QuickDesign CLI skill calls this voice continuity in its multi-segment Seedance 2.0 R2V workflow.